A bakery franchise runs its flour-ordering agent on Managed Agents with Claude Sonnet 5.5. During review, a teammate asks where the code tells Claude to think about a supplier's stock count before choosing the next lookup, and suspects that someone forgot a setting.

Nothing was forgotten. Reasoning between tool calls is known as interleaved thinking, and Managed Agents always has it on. The reason is structural: interleaved thinking is one part of adaptive thinking, and Managed Agents sets adaptive thinking itself, so the developer has no switch to add. With adaptive thinking, Claude determines when a tool result deserves more thought, which lets the ordering agent change course after it sees an unexpected count.

The Messages API describes the same feature slightly differently: there it is on by default as part of adaptive thinking, whereas Managed Agents has it always on.